**Q: Our engineers mostly live in Claude Code. Do the connector blocks I set on Enterprise custom roles follow them there?**

Yes. On Claude Enterprise plans, custom-role connector permissions are enforced in Claude Code: a blocked connector tool is rejected and appears as disabled. Claude Code adds one more layer, because Managed Settings policies and connector permissions combine by the most restrictive rule, so a tool is callable without a prompt only when both allow it. The enforcement applies to members whose role is set to "Custom" and to connectors your organization added under Organization settings > Connectors. A connector that an engineer runs locally on their own machine isn't governed by these permissions.